**Reading about caching and effort isn't making it click for me. I learn by running things. Is there something hands-on that shows what each change does to a Claude agent's cost?**

Try Anthropic's cookbook "Cost optimization on the Claude API", at platform.claude.com/cookbook/cost-optimization-cost-optimization. It is a notebook you can run yourself. It starts from a working agent, applies cost levers one at a time, and reports the cost per task after every step, so you can see what each change contributed.

"Lever" here means a control over spend on the Claude Platform. Free wins, such as prompt caching, cut spend without touching quality. Tradeoffs, such as effort and model choice, exchange cost for intelligence.